The technical lead at an architecture practice lists where staff use Claude and asks which tools could break when conversation history changes. Designers chat in claude.ai, developers use Claude Code, a drawing-index agent runs on Claude Managed Agents, and a specification helper is built on the Claude Agent SDK.

The concern is the prefix check, which fails on models with preserved thinking when `system`, `tools`, or earlier messages change after a thinking block was produced. Where Claude Code, claude.ai, or Claude Managed Agents manages the conversation history, nothing needs changing, so three items come off the list. The Claude Agent SDK carries a condition: when it manages the history, no change is needed only if the system prompt handed to the SDK stays the same. The specification helper is safe provided it doesn't alter that prompt, so that is the one thing to verify.